**Self-test: Claude API capacity on the Scale tier**

RPM, ITPM, and OTPM mean requests, input tokens, and output tokens per minute on the Messages API.

**1. Claude Opus 5 and Claude Opus 5.6 are both in use. Are their Scale limits equal?**
The token limits are equal at 10,000,000 ITPM and 2,000,000 OTPM. RPM differs. Opus 5.6/5.5, Sonnet 5.6/5.5, and Haiku 5.5 get 13,000, while Opus 5, Opus 4.x, Sonnet 5, Sonnet 4.6, and Haiku 4.5 get 10,000.

**2. What does Claude Fable 5.2 get on Scale?**
It gets 13,000 RPM, 4,000,000 ITPM, and 800,000 OTPM. Fable 5.1 and Fable 5 together have another allowance of the same size.

**3. Does Claude Mythos 5.1 traffic use up Fable capacity?**
It does not. Mythos 5.2, Mythos 5.1, and Mythos 5 sit outside the Fable limits and share their own set.

**4. Does splitting load between Claude Opus 4.8 and Opus 4.6 double capacity?**
No. Opus 4.8, 4.7, 4.6, and 4.5 (deprecated on the Claude API) share one set of limits, as do Opus 5.6 with 5.5 and Sonnet 5.6 with 5.5. Limit increases and workspace rate limits are shared too.

**5. A response shows `input_tokens: 50`. Was the prompt tiny?**
Not necessarily. That field covers only tokens after the last cache breakpoint. A 50-token question on a 200k-token cached document totals 200,050 tokens, found by adding `cache_read_input_tokens`, `cache_creation_input_tokens`, and `input_tokens`.

**6. How can 2,000,000 ITPM carry 10,000,000 input tokens a minute?**
An 80 percent cache hit rate does it: 8M tokens are cache reads, which the default limit ignores, and 2M are uncached. The reads are billed at the model's cache read rate, a fraction of the base input price.